Reviewing a draft protocol, a study physician wonders where the dosing and safety material in the treatment chapters came from. Step 3 of the clinical-trial-protocol skill, part of Anthropic's anthropics/healthcare repository, names three data inputs for Sections 6-7. The intervention metadata supplies the intervention's type, name, classification and regulatory status. The Step 1 clinical research summary supplies similar trials, dosing information and safety profiles. The existing protocol draft supplies the study design, endpoints and schedule of activities. For structure and regulatory requirements, Step 3 follows the protocol template selected in Step 2, adapted to the specific intervention and indication. Its stated quality principles are comprehensive over brief and specific over generic. To trace a dosing statement, the physician would start with the research summary, `waypoints/01_clinical_research_summary.json`.